**Setup log for a Claude Enterprise MCP tunnel: `maximum of 2 non-archived certificates`. Fix?**

The tunnel has no room for another certificate authority (CA), so free a slot:

1. Work with an Owner (Owner or Primary Owner in claude.ai) to revoke a certificate that's unused.
2. Run setup again. If you already removed the install whose setup failed, add the cluster or the host again instead.
3. Test the tunnel with a tool call to confirm the fix.

Be sure the CA really is unused before step 1. Any install that still depends on a revoked CA starts failing requests immediately, and it keeps failing until an Owner adds that CA back or you replace it.